OpenShell 0.1.2 is the release on which the NVIDIA OpenShell quickstart for Claude Managed Agents is tested. NVIDIA's documentation under `latest` follows the newest release instead, so the two can diverge. Where they disagree, use the tagged copy of the policy pages: `docs/how-it-works/policies` at the `v0.1.2` tag of the NVIDIA/OpenShell repository, at https://github.com/NVIDIA/OpenShell/tree/v0.1.2/docs/how-it-works/policies.